**Q: I'm writing our internal wiki entry on how Claude models get named in API calls. Which concepts should it cover, and what official page can I link?**

Cover three: model IDs, aliases and pinned snapshots. Claude Platform explains how all three work on the page titled "Model IDs and versioning", found at https://platform.claude.com/docs/en/about-claude/models/model-ids-and-versions, so that is the link for your wiki. A concrete illustration helps readers, and Claude Opus 5.5 supplies one, since its model ID depends on the platform. It is `claude-opus-5-5` on the Claude API, `anthropic.claude-opus-5-5` on Amazon Bedrock, and `global.anthropic.claude-opus-5-5` on Amazon Bedrock (bedrock-runtime). For the rules on aliases and pinned snapshots, send readers to the official page.